**Proving TOOLS.md before adding a cluster**

A cluster brings its own unknowns to a binder design run, so the file that describes how each tool is called should be shown to work beforehand. In Binder Gauntlet (anthropics/life-sciences) that file is `TOOLS.md`, which the user fills in for Claude. The way to prove it, as the cluster README recommends, is a single run on one GPU first. In the plugin's terms, the order is Route A once, and only afterwards Route B, the route that submits GPU steps through `kubectl` or `sbatch`.